To get an existing endpoint's signing secret encrypted with your customer-managed encryption key, an ordinary update isn't enough, because updates encrypt `name` and `description`. A brand-new endpoint needs no extra step, since creation encrypts all three values while the default workspace's key is in effect. For Claude API organization webhooks (beta), the request that encrypts the secret of an existing endpoint is:

```
POST /v1/organizations/webhooks/{webhook_endpoint_id}/regenerate_signing_secret
```

The old secret stops working at once, so update your receiver right away.